The **Identity provider** selection on the **Client authentication** tab names the issuer that signs your back end's tokens when an app for signing in with Claude (beta) uses signed-JWT authentication. AWS, Google Cloud, and Kubernetes are examples. To add an issuer in the Claude Console, click **Register a new issuer**, fill it in, and click **Register**, or go through Workload Identity Federation. Another OpenID Connect (OIDC) provider also works as a federation issuer if it lets you set the JWT's audience.